**Corporate proxy support in Claude Code**

Claude Code supports corporate proxy configurations, with LiteLLM as one example. The support comes with a condition: the proxy has to support the Anthropic API spec. When problems appear with a proxied setup, a common origin is port restrictions in restricted environments, which makes ports a useful thing to check during troubleshooting.